**Q: Bare minimum files for a custom Claude skill?**

One directory with one file in it, called skill.md. That file is the core of the skill, and it has to start with YAML frontmatter, a block of metadata at the top, holding two required fields: `name` and `description`. For example:

```yaml
name: Brand Guidelines
description: Apply Acme Corp brand guidelines to presentations and documents, including official colors, fonts, and logo usage.
```

Beyond that minimum, a skill can also contain additional metadata, instructions for Claude, reference files, executable scripts, or tools. Skills require code execution to be enabled.